# Design note: seats and billing when people join a Claude Team organization on their own

**Context.** A company on a Claude Team plan wants new hires to join through organization discovery, which lets a person signing up with a work email address find the company's organization. All of its seats are currently in use. The behavior described here is the same on Enterprise plans.

**Where it is configured.** An Admin, Owner or Primary Owner goes to Organization settings > Organization and access and clicks the toggle under Discoverable for the domain that users should search for. The remaining step is New member approval, found under User provisioning, which offers two modes.

**Option A: "Approve automatically."** A new hire who asks to join is added without review to the lowest available seat tier. Billing starts the moment that person joins. Since this organization has no available seats, billing would auto-expand and a new seat would be purchased immediately.

**Option B: "Require admin approval."** Each join request goes to an admin for individual review, and the requester stays outside the organization until the admin approves. Billing starts at approval. If no seat is available at that point, a new one is purchased.

**Scope of the setting.** Whichever mode is selected applies to discovery join requests and also to invitations sent by existing members of the organization.

**Decision.** The company selects "Require admin approval." Its admin wants to see each request before a seat is bought, and accepts that new hires wait for approval before they are added. A company that preferred immediate access, and accepted immediate seat purchases, would select "Approve automatically."